**Anthropic Java SDK 3.14.0**

Version 3.14.0 of the Anthropic Java SDK came out on 2026-11-24 with four API features. It added support for compliance review cases, notices and items. Google-managed data controls were added twice over, once for Google Cloud projects and once for user profiles. The fourth feature was a shorthand for a federation rule's service account target.